Anthropic's triage-nda skill, found in the legal plugin of the knowledge-work-plugins repository, sets three positions on remedies in a non-disclosure agreement (NDA). It treats as standard an acknowledgment that breach may cause irreparable harm and that equitable relief, listed under the heading of injunctive relief, may be appropriate. It says liquidated damages clauses, meaning damages determined in advance, should be avoided in NDAs. For mutual NDAs, it asks that remedies provisions apply equally to both parties rather than being one-sided.